Modified Intent-to-Treat (mITT) is an analysis population that Anthropic's clinical-trial-protocol skill defines for use if applicable. It contains all randomized participants who received at least one dose of study intervention and excludes those who were randomized but never dosed, for example after consent withdrawal before dosing. It serves for supportive efficacy analysis and may be the primary efficacy population if specified. When it is primary, the skill (in the anthropics/life-sciences repository) asks for a justification, such as "Participants never dosed have no opportunity to benefit".